# Design note: skipped Code Reviews and Claude Approvals

**Context.** PR Steward is the Claude Code feature that pushes fixes to GitHub pull requests. Code Review is billed separately and reports a **Claude Code Review** check. Claude Approvals evaluates a policy and reports a **Claude Approvals** check. This note covers how the three interact when **Skip reviews of Steward's own pushes** is on.

**Scope of the switch.** With Code Review and PR Steward both on, the switch lives at **Organization settings > Claude Ship** in two places: under the **Steward** switch for the organization, and behind **Edit** for an individual repository. The repository's choice takes precedence, so one repository can differ from the rest.

**Remaining cost.** Skipping isn't absolute. Examples of PR Steward pushes that can still start a billed review:

* The push arrives while a review of that pull request is queued or running.
* The push lands on top of a commit from someone else that Code Review hasn't finished reviewing.

**Effect on Approvals.** Where a policy condition depends on Code Review's result, a skipped review has several possible outcomes, including these:

* Approvals counts the result of an earlier review, for instance one that the policy's `reuse` key keeps. **Claude Approvals** can then pass on commits that Code Review skipped.
* Approvals starts a review on its own, which is billed.
* The **Claude Approvals** check fails. Commenting `@claude review` supplies the policy with a new result.

**Risk.** A required **Claude Code Review** check passes on skipped pushes, so PR Steward's commits can merge unreviewed. Before enabling the switch, require an approval after each push with branch rules, and check whether the Approvals policy allows merges without human review.